Doppel's Head of Applied Cyber, quoted in Anthropic's case study of the social engineering defense company, said Doppel had learned that it is important to invest in measuring performance as much as in the agent itself. The executive named three elements: building evaluations early, making sure they reflect real customer value, and having a feedback loop from the real world. According to this executive, "This foundation provides the confidence to move faster as the models get better."